The operations lead at an architecture studio manages the firm's Claude Team plan. Before changing how people sign in, he wants to know how widely the studio's email domain is already used with Claude. So far he has been walking from desk to desk and asking.

Claude's admin settings hold this information for verified domains. He navigates to the Organization and access section at claude.ai/admin-settings/organization and clicks "Domain memberships" in the Domains section. There he can review information about the studio's verified domains and their usage across Claude organizations, or download the details in CSV or JSON format. It's a useful check before single sign-on (SSO) is enforced, because people with existing accounts who aren't added to the SSO application lose access once "Require SSO for Claude" is enabled.